A travel-planning service in Lisbon keeps its books in euros. Its developer would like each itinerary-building agent to have a spending limit, and she plans to express that limit in euros too.

Session budgets in Claude Managed Agents (beta, header `managed-agents-2026-04-01`) provide the limit, as a hard ceiling on what one session spends at public list rates, but they work only in US dollars. The `max_list_cost.currency` field takes an uppercase ISO-4217 currency code, and `USD` is the sole supported value. She therefore picks a dollar figure and writes it in cents. A $3 cap looks like this in the Python SDK:

```python
session = client.beta.sessions.create(
    agent=agent.id,
    environment_id=environment.id,
    budget={
        "type": "limit",
        "max_list_cost": {"amount": "300", "currency": "USD"},
    },
)
```

The code is written in capitals, as `"USD"`.